**Deprecated to Removed: minimum periods in MCP**

A Deprecated feature of the Model Context Protocol (MCP), one that is scheduled for removal, remains in the specification for at least twelve months before it becomes eligible for removal. The feature lifecycle and deprecation policy has an expedited-removal exception, under which the minimum is ninety days. Once the applicable period has passed and the feature is eligible, it may be Removed in a future revision.